An office manager who knows some Python has a long sublease and wants its main points as bullets. The `basic_summarize` function from the Claude Cookbook guide "Summarization with Claude" is a starting point that uses the Anthropic Python SDK and `claude-sonnet-5-5`:

```python
def get_text(response):
    text_blocks = [block.text for block in response.content if block.type == "text"]
    if not text_blocks:
        raise ValueError(f"No text block in response (stop_reason={response.stop_reason})")
    return "".join(text_blocks)

def basic_summarize(text, max_tokens=8192):
    prompt = f"""Summarize the following text in bullet points. Focus on the main ideas and key details:
{text}
Wrap your entire summary in <summary></summary> tags.
"""
    response = client.messages.create(
        model="claude-sonnet-5-5",
        max_tokens=max_tokens,
        system="You are a legal analyst known for highly accurate and detailed summaries of legal documents.",
        messages=[{"role": "user", "content": prompt}],
        stop_sequences=["</summary>"],
    )
    return get_text(response).split("<summary>", 1)[-1].strip()
```

Here `client` is an `anthropic.Anthropic` instance created with her API key. The stop sequence ends generation at the closing tag, and the final line removes the opening tag. This simple approach may miss nuances of legal or financial documents, and its output format is not standardized across reruns.